After a weekend of experimenting, hobbyist game developer Dario had about twenty throwaway chats on his Claude Pro account. He started removing them one by one, opening each chat, clicking its title and deleting it, and gave up after the fifth.

Bulk deletion handles this faster. In Claude's consumer products, such as Claude Free, Pro and Max, Dario can delete multiple conversations at once from Recents, the list of his conversations:

1. Hover over the left side of the window and select "View all" to open Recents.
2. Hover over each conversation to delete and check the selection box that appears.
3. When all unwanted conversations are selected, click the "Delete Selected" button.

The procedure covers consumer plans, while commercial products such as Claude for Work and the Anthropic API follow separate guidance.